An answer built on inference, analogy or best practice gets a Low rating and must be clearly labeled as inference, never presented as fact. Web pages, forums and third-party documentation rank slightly higher at Low-Medium, because they might not match the particular situation. Chat, email and calendar notes reach Medium, limited by being informal and possibly speculative or out of context. These ratings belong to Tiers 5, 4 and 3 of the source ranking in `/customer-research`, a skill in the customer-support plugin of Anthropic's knowledge-work-plugins repository.